A print shop's quoting app needs Claude to look up paper stock on a Model Context Protocol (MCP) server in the back office. The developer already has an active MCP tunnel on Claude Platform (a research preview connecting a workspace to private MCP servers) and keeps searching for a special tunnel request format.

The Messages API uses tunneled servers through the MCP connector, its standard format for remote MCP servers. Only the `url` is tunnel-specific, with host `<subdomain>.<your-tunnel-domain>`. In Python:

```python
import anthropic

client = anthropic.Anthropic()

response = client.beta.messages.create(
    model="claude-opus-5-6",
    max_tokens=1000,
    messages=[{"role": "user", "content": "How much matte cardstock is left?"}],
    mcp_servers=[
        {
            "type": "url",
            "url": "https://stock.YOUR_TUNNEL_DOMAIN_HERE/mcp",
            "name": "stock",
        }
    ],
    tools=[{"type": "mcp_toolset", "mcp_server_name": "stock"}],
    betas=["mcp-client-2025-11-20"],
)
```

The request must be made in the workspace where the tunnel was created. The path depends on the server, and the proxy forwards it untouched. The tunnel does not authenticate to the server, so any OAuth or bearer token is supplied separately.